**Q: My update code serializes unset fields as `null`. Harmless for a Claude Managed Agents `multiagent` block, right? Same as leaving them out?**

No, the two differ. In an update that keeps the `multiagent_20261001` type, an omitted setting or field holds on to its stored value. One sent as `null` resets to its default, along with everything nested inside it, whatever you had stored.

Both `workflows` (dynamic workflows) and `subagents` (delegation) default to enabled, so a stray `null` on either turns it on. Switching one off takes an explicit value:

```json
{
  "multiagent": {
    "type": "multiagent_20261001",
    "workflows": { "type": "disabled" }
  }
}
```

It then stays off until a later update turns it on again. Drop unset keys before sending. Managed Agents is in beta, and this type isn't available on Amazon Bedrock.